**Stopping Ubuntu from overriding your bubblewrap profile**

Adding an AppArmor profile for bubblewrap, so that Claude Code's Bash sandboxing works on Ubuntu, may need one more step, because a profile of Ubuntu's can override yours. Check whether it exists, as it does on Ubuntu 26.04, and link it into AppArmor's `disable` folder if so:

```bash
sudo ln -s /etc/apparmor.d/bwrap-userns-restrict /etc/apparmor.d/disable/
```

The profile this disables is `bwrap-userns-restrict`. While your own profile stays installed, other programs can also get past Ubuntu's user namespace restriction via bubblewrap.